Nowhere in this Python read of an organization's Claude IP allowlist does a beta header appear:

```python
client = anthropic.Anthropic()

allowlist = client.beta.organization.ip_allowlist.retrieve()
```

The Anthropic SDK supplies it, and the `ant` CLI does likewise. The underlying Admin API endpoint, `/v1/organizations/ip_allowlist`, is in beta and expects two headers whether the request reads or replaces the list. Code that builds the HTTP request itself therefore includes the `anthropic-version` header together with `anthropic-beta: admin-ip-allowlist-2026-10-22`.